**Acting on a rejected gateway session or a held message in VS Code**

When the Claude apps gateway stops accepting a user's session, the error in Claude Code's VS Code extension carries a Sign in link, as of release 2.1.333. That release also gave VS Code users a way to decide on messages from other sessions that are being held. Such a message can be handled with one of three buttons, labelled Deny, Deliver and Always deliver.